A VP of sales doubts that simulated practice changes how quickly reps can handle a launch alone, and he asks for numbers. Anthropic's case study on Impel, an AI vendor to automotive dealers and OEMs, reports results for its Claude-built dealer roleplay agent. Ramp time, the period reps need to get comfortable with a new product, used to run 3 to 6 months and now averages 1 month of structured roleplay and certification. SVP of Operations Britt DeJohn said "there's up to 20% fewer escalations in the first two months of a new product or feature rollout," because reps feel more comfortable in the knowledge themselves. In the month before the case study, roughly 25% of Impel's go-to-market staff practiced voluntarily, beyond any certification requirement. "That wasn't mandated," DeJohn said.